# Pre-flight checklist before adding a version to a Claude Enterprise plugin

Run through these items before calling `POST /v1/organizations/plugins/{plugin_id}/versions` in the Plugins API. The API serves Claude Enterprise organizations only.

- [ ] **Key.** The Enterprise Admin API key has `write:plugins`.
- [ ] **Owner.** The organization owns the plugin. A member-owned plugin answers `403`.
- [ ] **Marketplace.** The plugin is in a `manual` marketplace. One synchronized from Git answers `400`, and the change belongs in the repository.
- [ ] **Name.** The `name` in the uploaded manifest is identical to the plugin's `name`. Any difference answers `400`.
- [ ] **Contents and size.** The upload satisfies the requirements that apply when creating a plugin, and it uses the same `files[]` and `release_notes` fields. A violation answers `400`, and a body larger than 200 MB answers `413`.
- [ ] **Skill names.** If the plugin is in the library marketplace, no newly added skill shares its name with an organization skill. Otherwise expect `409 skill_name_taken`, which you resolve by renaming the skill or removing the organization skill in claude.ai.
- [ ] **Baseline.** The current `latest_version_id` is written down. You need it to work out whether a failed upload was stored, because a `5xx` other than `503 registration_pending` leaves that uncertain.

In the Python SDK, the baseline read (which needs `read:plugins`) and the upload look like this:

```python
import anthropic

client = anthropic.Anthropic()
plugin_id = "plugin_01Hq3vX8kZcN2mB7pR4tY9wL"

baseline = client.organization.plugins.retrieve(plugin_id).latest_version_id
print(f"latest before upload: {baseline}")

with open("dist/sales-toolkit.zip", "rb") as archive:
    version = client.organization.plugins.versions.create(
        plugin_id,
        files=[archive],
        release_notes="Adds the call-prep command.",
    )

print(f"id: {version.id}")
```

A successful call returns the new version.